# Checklist: wrapping up work in Claude Code

A Claude Code session is one run of `claude` in a directory, lasting from launch to exit. Its conversation history is its own, while the project memory file `CLAUDE.md` persists across sessions. This checklist covers the moment when a task ends or you step away.

- [ ] **Inspect what changed.** `/diff` opens an interactive viewer showing uncommitted changes and per-turn diffs.
- [ ] **Undo a wrong turn.** `/rewind` returns the conversation and/or your code to an earlier checkpoint.
- [ ] **Take the snippet you need.** `/copy` sends the last response, or a code block you select, to the clipboard.
- [ ] **Keep the full discussion if it matters.** `/export` saves the current conversation to a file or to the clipboard. Do this before clearing, because clearing wipes the history.
- [ ] **Decide what comes next**, using the table below.

| Situation | Command | Effect |
| --- | --- | --- |
| Same task, long conversation | `/compact` | Summarizes the conversation so far to free up context, and takes optional focus instructions |
| New, unrelated task | `/clear` (aliases `/reset`, `/new`) | Wipes the conversation history, while project memory stays |
| Done for now | `/exit` (alias `/quit`) | Quits the CLI |
| Back the next morning | `/resume` (alias `/continue`) | Reopens a previous session to continue where you left off |

"Context" in the first row refers to the context window, the amount of text that the model can hold at once. The choice between the first two rows depends on whether the earlier discussion is still useful: `/compact` keeps a summary of it, and `/clear` starts over without it.